Duplicate completion events from a worker can make an application answer a finished tool call again. The Claude Messages API allows no result after a call's final one, so the extra block has to go, and Claude doesn't receive its output. The history decides the 400 message. With no Claude response between the two results, it's `each tool_use must have a single result`. After a running result and then a final one, it's `was sent after the call ended`. When the first result was final, it's ``unexpected `tool_use_id` found in `tool_result` blocks``.